The Sign in with Claude flow (beta) has four steps. First, the user chooses Claude, from the developer's connector or login page, and signs in to Claude. Second, Claude's approval page displays the app's name and what it asks for: an identifier for the user's account and, if the app requests them, the email address and name. Third, the user approves, and the browser returns to the developer's server. Fourth, the app receives a signed ID token that carries those details.